Editing a plugin or resubmitting it after Anthropic's directory has rejected the submission closes off the appeal: either action is enough to make the rejection unappealable. A developer who disagrees with the rejection should therefore leave the plugin unchanged until the appeal is filed. To file it, open the plugin from **Submissions** in the developer portal at claude.ai/directory/manage and select **Appeal this decision**.